**Q: How long can my collector be down before the Claude API gives up on the telemetry destination? I'd like an exact number for our runbook.**

There is no number you can rely on. The Claude API disables a telemetry destination (a beta organization resource for OpenTelemetry export) when deliveries to it fail, with no successful delivery in between, for longer than a threshold. Anthropic configures that threshold, and it is not part of the API contract.

When this happens, the destination's `state` becomes `disabled` with reason `sustained_failure`. The reason is `invalid_address` instead if the most recent failed delivery failed with an invalid address, such as a hostname that doesn't exist. Your runbook should handle both reasons and note that spans produced while the destination is disabled aren't delivered later.